The Zoom plugin's Meeting SDK Windows runbook covers join failures in the second entry of its "Fast Decision Tree": "UI loads but cannot join -> wrong role/ZAK/password field or invalid meeting data." A ZAK is the credential that the runbook lists for host start flows when needed. The runbook belongs to a partner-built Claude plugin in Anthropic's `knowledge-work-plugins` repository and is used before deep debugging of a Zoom Meeting SDK app.